**Setting a dropdown or checkbox without clicking through it**

Imagine a signup form with a country dropdown and a newsletter checkbox. In Claude's browser use tool, both can be set directly: the dropdown receives the option's visible text (or its underlying value), and the checkbox receives `true` or `false`. Each call points at the element by reference, using the `RefTarget` shape rather than viewport coordinates. The member that does this in `browser_toolset_20260801` is `form_input`, whose `value` accepts strings, numbers and booleans. Your executor, the application code that drives the browser, performs the change.